Hannah sells catering to offices and has a spreadsheet of a dozen companies to contact. Reading every email to every company would take her evening, yet she wants to know what each one will see first.

For a sequence that goes to a list rather than one prospect, the outreach-composer skill in Anthropic's Small Business plugin tells Claude to show one fully worked example plus the personalization plan. Hannah would read message 1 in full for one company, then scan a table of how message 1 opens for each of the others. The skill's sample, for 12 prospects, titles that table "How the other 11 open":

```
| Company | Message 1 opens with |
|---|---|
| Corwin & Bay | Facilities Manager posting, Apr 2 |
| Fairmount Commercial | Second location opened in February |
| Alder Ridge | No trigger found — honest cold intro, shorter |
```

The full example shows her the wording, and the table shows what changes per company.